**Once the FiftyOne plugin for Claude is installed, I can just type what I want in plain English, right?**

Right. After installing the FiftyOne plugin from the Claude plugin marketplace, you ask naturally for what you need. Its listing gives example prompts, including these:

- "Find and remove duplicate images in my dataset"
- "Run object detection on my dataset using a Zoo model"
- "Evaluate my model predictions against ground truth"
- "Curate my dataset for training"
- "Create an embeddings visualization of my dataset"
- "Scaffold a new FiftyOne plugin"

One condition applies: dataset operations require the FiftyOne MCP Server (`fiftyone-mcp`) to be running.